Searching stored logs for a test prompt from a Claude Desktop on third-party (3P) device can go wrong in two ways. If the files received no new records at all, look at the OpenTelemetry Collector's own log and at the collector address set in `otlpEndpoint`. If the result has no line for a content category that was configured, such as `userPrompts` or `toolDetails`, review `otlpContentCapture`, restart Claude Desktop, and repeat the check.